Duplicate-looking content in a Claude Enterprise Compliance API export is expected when a chat in the unified Claude experience continues in a cloud session: most of the work shows up as a chat and again as a `cowork_remote` remote session. Discarding either copy can lose material. User messages in the remote session omit attached files and long pasted text and usually give no hint of them, while the chat lists them in `files`. To retrieve the chat itself, cloud part included, use the chat endpoints (Get chat messages).